A developer timing structured outputs calls to Claude Haiku 5.5 may see that the very first call with a new JSON schema is slower than the calls after it. The added time goes to grammar compilation: the Claude API builds a grammar from each schema and then stores it in a cache. This behavior covers Claude Mythos Preview as well as all models numbered 5.5 or lower.